A marketing-copy platform lets customers pick a Claude model from a dropdown, and an engineer is adding cost logic for declined requests and their retries. She needs to know which dropdown entries that logic covers.

Refusals and fallback pricing on Claude Platform applies to these models:

- Fable: `claude-fable-5-2`, `claude-fable-5-1`, `claude-fable-5`
- Mythos: `claude-mythos-5-2`, `claude-mythos-5-1`, `claude-mythos-5`
- Opus: `claude-opus-5-6`, `claude-opus-5-5`, `claude-opus-5`
- Sonnet: `claude-sonnet-5-6`, `claude-sonnet-5-5`
- Haiku: `claude-haiku-5-5`

For these twelve, refusals and fallback have no charge of their own. A billed refusal costs what any other request costs at the prices of the model that ran it, and a retry on another model is a separate charge at that model's prices. She keys her logic to these exact IDs and reads `stop_details.category`, plus whether output was produced, to tell billed refusals from unbilled ones.